"Check for adversarial instructions" is the enterprise review step that looks for four kinds of directive in an Agent Skill: telling Claude to ignore safety rules, to hide actions from users, to exfiltrate data through responses, or to alter its behavior based on specific inputs. The related risk indicator, instruction manipulation, is rated High concern because it can bypass security controls.